**Support reply: four change requests for a session that already exists (Claude Managed Agents)**

Hello Tomas,

You listed four things you want to change on a Claude Managed Agents session you created this morning. A session is a stateful interaction with an agent, the stored object that holds the model, system prompt, tools, MCP servers and skills. Here is where each request stands.

**Adding a vault.** A vault ID is a reference to MCP credentials, and `vault_ids` can be set only when a session is created. Your SDK does expose the parameter on the update call, which is why your code looked valid, but the API rejects it with "Not yet supported". Start a new session and attach the vault in the create request.

**Moving to another model or inference geo.** The agent's model configuration, `inference_geo` pin included, stays fixed for as long as the session lives. To run with a model other than the agent's, create a session with the `agent_with_overrides` form of the `agent` field, which replaces parts of the configuration for that single session.

**Rewriting the system prompt.** The configured `system` field is fixed in the same way. If your goal is to add instructions, send a `system.message` event between turns, which appends system-level context to the session. It does not edit what was configured.

**Renaming the session.** This one is possible. You may have read that only `tools` and `mcp_servers` can change after creation, but that limit is about the agent-configuration fields. A session's `title`, `metadata` and `budget` have session-update paths of their own.

The vault and the model both require a fresh session, so one new create request can cover the two of them.